The quality floor is the eval score that a Claude model and effort configuration must reach to count as a pass in a cost-reduction search. It is pre-registered before round 1 with its rationale stated; the baseline's best repeat is one example. It is never the baseline mean read after the fact. One measured migration registered its floor above the baseline mean, because a one-repeat score at or just under that mean is as likely below baseline as at it, and so is not admissible evidence of parity.